**Comparing two cell groups while accounting for batch effects**

Single-cell datasets often carry batch effects from different donors, experimental batches, technologies or studies, which matters when comparing gene expression between two cell types such as T cells and B cells. Anthropic's bio-research plugin, in its scvi-tools reference on scRNA-seq integration, states that scVI offers differential expression that takes those batch effects into account. The comparison groups cells by `cell_type` and is made through the scVI model's `differential_expression` method.

```python
# DE between groups
de_results = model.differential_expression(groupby="cell_type", group1="T cells", group2="B cells")
```